Event listeners are registered at the very start of a Zoom Video SDK iOS session's lifecycle, together with initializing the SDK client or context. The session token is then generated or fetched from the backend. Only after that does the app join the session and establish its media streams, and while the session is active it handles participant, media and control events. This four-step sequence is the "Confirm Lifecycle Order" check in the Video SDK iOS runbook of the partner-built Zoom plugin, kept in Anthropic's knowledge-work-plugins repository.